The quickstart examples for Claude Managed Agents (beta) target the Claude API. Two cloud platforms have setup steps of their own, which take the place of the Claude API setup: Claude Models on Google Cloud (Anthropic managed) and Claude Platform on AWS. A developer on either one completes that platform's setup and adapts the examples to it.